**Decision guide: where each piece of information belongs**

Sections 10.1.4 and 10.1.6 and the governance part between them in FDA-Clinical-Protocol-Template.md, the NIH/FDA protocol template in the clinical-trial-protocol skill of Anthropic's anthropics/healthcare repository, place some content in the protocol and some in other documents.

**Is it a position on genetic testing?** Write it in Section 10.1.4, Future Use of Stored Specimens and Data, which calls for a statement that genetic testing will or will not be performed. Related information on future use of study records is found in Section 10.1.3 (Confidentiality and Privacy) and Section 10.1.9 (Data Handling and Record Keeping).

**Is it permission to share data?** In the example text for Section 10.1.4, it belongs in the informed consent. That example keeps data at a Data Coordinating Center for analysis and storage, then sends the de-identified archive to a Data Repository after the study is completed, for researchers including those outside the study.

**Is it contact information?** Section 10.1.5, Key Roles and Study Governance, takes it for two people, the Principal Investigator and the Medical Monitor: name, degree, title, institution name, address, phone number and email.

**Is it about committees or staff?** Leadership committees such as a Steering Committee, Executive Committee or Subcommittee get a brief description with their roles in Section 10.1.5, without a required list of members. Country-specific administrative requirements or functions that materially affect study conduct go there too. Study team roles and responsibilities should be listed in the document the template abbreviates as MOP.

**Is it a rule for the Data and Safety Monitoring Board (DSMB)?** The example for Section 10.1.6, Safety Oversight, uses an approved charter, written and reviewed at the board's organizational meeting, when each data element to be assessed is clearly defined. The protocol names who receives DSMB input: the sponsor, National Institutes of Health staff or another party.